At Ben's fintech startup, the AWS team moved the service from which instances get their metadata to a different address. Ben operates Claude Code's self-hosted Agent Proxy on one of those instances. He entered the new location as `http://metadata.corp.internal`, and the value was rejected.

The variable he needs is `AWS_EC2_METADATA_SERVICE_ENDPOINT`, which points the Agent Proxy to a moved instance metadata service on AWS. It has no default. The value is an `http://` or `https://` URL whose host is an IP address, and a host name is refused. Ben looks up the address and writes it directly:

```bash
export AWS_EC2_METADATA_SERVICE_ENDPOINT=http://10.20.0.4
```

He restarts the proxy, since it reads environment variables when it starts. The Agent Proxy doesn't send session traffic to this address, so requests from programs in sessions aren't forwarded to `10.20.0.4`.